**I'm new to mods. Mine is supposed to play a sound when a job finishes, but in a cloud session in the Claude Desktop app's Code tab I hear nothing. Is there a mute switch somewhere?**

There is, and it's worth checking first when a Claude Code mod's `$.audio.play` call is silent in a cloud session in the Desktop app's Code tab. Once the app receives a clip, a speaker button appears in the session's title bar. A crossed-out button means sound is off. Select it to turn sound on, then trigger the clip again. If the button never appears, or the clip stays silent with sound on, the window focused and no error from the call, troubleshoot it as a mod that does nothing: run `claude plugin validate` on the mod's directory and look for a line naming your mod.